**I'm building my JSON payload for Create Workspace Member. Should `workspace_id` sit next to `user_id` in the body?**

No. In the Claude API's beta Create Workspace Member endpoint, `workspace_id` is a path parameter, meaning that it is part of the URL. It is a string holding the ID of the Workspace you are adding the user to. The body parameters are only `user_id` and `workspace_role`.

For a Workspace with the ID `wrkspc_01AbCdEfGhJkLmNpQrStUvWx`, you would POST to this address:

```
https://api.anthropic.com/v1/organizations/workspaces/wrkspc_01AbCdEfGhJkLmNpQrStUvWx/members
```

The confusion is understandable, because the response object does include `workspace_id` as a field alongside `user_id`. On the request side, it belongs in the path.